**Upgrade memo: moving three services off a 0.x Anthropic Python SDK**

Our three services still pin a 0.x release of `anthropic`, the Python SDK for the Claude API. This memo sets the order of work for moving them to v1.

**Step 1: interpreter.** The SDK needs Python 3.10 or later. Any build image running an older Python gets updated before the package does.

**Step 2: breaking changes.** The move from 0.x to v1 includes breaking changes. The v1 migration guide in the anthropics/anthropic-sdk-python GitHub repository lists them, and each service owner checks their code against that list.

**Step 3: install line per service.** Platform support comes through pip extras, the bracketed names after the package.

| Service | Platform | Command |
|---|---|---|
| Summarizer | Amazon Bedrock | `pip install "anthropic[bedrock]"` |
| Ticket router | Claude Platform on AWS | `pip install "anthropic[aws]"` |
| Report writer | Microsoft Foundry | `pip install anthropic` |

The report writer's line has no brackets because Microsoft Foundry support is part of the base package. The two AWS rows are not interchangeable: `bedrock` and `aws` serve different integrations.

**Step 4: smoke test.** This synchronous script calls the Claude API with the `Anthropic` client and confirms that the upgraded package imports and completes a request:

```python
from anthropic import Anthropic

client = Anthropic()

message = client.messages.create(
    max_tokens=1024,
    messages=[{"role": "user", "content": "Hello, Claude"}],
    model="claude-opus-5-6",
)

for block in message.content:
    if block.type == "text":
        print(block.text)
```

The loop walks the blocks in `message.content` and prints the `text` of those whose `type` is `"text"`.